Some Leveraged Buyout (LBO) templates record outflows as negative numbers, while others record them as positive. Because of that variation, the template in hand decides: Claude is instructed to adopt its sign convention and apply it the same way from start to finish. The rule appears among the core principles, under the label "Maintain sign convention consistency", in the lbo-model skill that Anthropic publishes in its GitHub repository anthropics/financial-services.